**`tool_use_limit_reached_error` and `compaction_limit_reached_error` in the Anthropic C# SDK**

`tool_use_limit_reached_error` and `compaction_limit_reached_error` are session error types that version 13.4.0 of the Anthropic C# SDK added on 2026-11-02. The same version added generally available (GA) methods for analytics, spend limits and RBAC (role-based access control). It also added `user_profile_id` to two resources, External Keys and Workspaces.